**Briefing: access and safeguards in the Steadybit connector**

**Subject.** The Claude marketplace lists a connector for Steadybit, a platform for reliability and chaos engineering. The connector is meant for uncovering reliability risks in systems through chaos experiments, which it helps design, run and analyze. Starting such an experiment means injecting a fault, so two questions matter to anyone connecting it: what Claude can reach, and what happens before a fault goes in.

**Whose access does Claude use?** The user's. The connector acts as the person who is using it, and everything Claude sees through it is scoped to that person's own permissions.

**How far does that access extend?** It is limited in three ways:

- to the user's teams,
- to the environments of those teams,
- to the actions those teams may run.

**How are the tools labeled?** Tools that only read data are annotated as read-only. Starting an experiment is marked destructive.

**What does the labeling lead to?** The connector's listing draws the consequence directly: "Read-only tools are annotated as such, and starting an experiment is marked destructive, so Claude asks before injecting a fault." The confirmation is the listing's own description of how the connector behaves in use.

**How the two safeguards differ.** Permission scoping sets the outer limit on what is visible and which actions are available at all. The destructive marking applies inside that limit, at the point where an experiment that the user's teams may run is about to start.